Nadia's first attempt at an arithmetic function for her Claude agent returned raw floats and threw an exception whenever the model sent malformed input. She wants a pattern where both good and bad outcomes come back in the same form.

The `calculator` function in the Claude Cookbook "Tool evaluation" notebook (Python, September 10, 2025) always returns text:

```python
def calculator(expression: str) -> str:
    try:
        result = eval(expression, {"__builtins__": {}}, {})
        return str(result)
    except Exception as e:
        return f"Error: {str(e)}"
```

A successful calculation is converted with `str(result)`. Any exception is caught, and its message is returned after the prefix "Error: " rather than being raised. Either string becomes the tool result sent back to the model. The `eval` call is meant for demonstration; production code should use something safer, such as a math expression parser.